**Q: I heard n8n got its Claude-based workflow tool into production in only a couple of months. Is that right?**

Yes. The first iteration of n8n's AI Workflow Builder, a chat interface that turns a description of an automation into an n8n workflow, took roughly two months from concept to production, according to the Claude customer case study on n8n. The product was built on Claude. It was not the company's first AI work: n8n had been shipping AI features since 2023. The two-month figure covers the first production version only, and the architecture changed after launch.